`PREFLIGHT.md` is a conditional input to the `modernize-brief` command of the code-modernization plugin. It holds two things that no other file has. The first is the human's answers to preflight Check 0: scope, local build and test, bespoke build infrastructure, prior attempts, and what is off limits. The second is the Check 6 scope boundary: whether the legacy code is a slice of a larger codebase, and what outside it depends on code inside it. When the file exists, both constrain the plan more than anything derivable from the code, and a human's answer is never overridden with a guess.